**Q: I've been treating `description` on `anthropic_beta_memory_store` as a note for teammates reading our Terraform. The agent never sees it, does it?**

The agent does see it. When the memory store, a named container for agent memories, is attached to a session, its `description` is included in the agent's system prompt. Word it to be useful to the agent. The argument is optional in the Anthropic Terraform provider and takes free text of up to 1,024 characters describing what the store contains. The provider's example reads like this:

```terraform
resource "anthropic_beta_memory_store" "example_beta_memory_store" {
  name        = "team-runbooks"
  description = "Runbooks the agent reads before acting and extends with what it learns."
}
```